**What happens to Claude Tag settings omitted from a Terraform resource**

*Q: I assumed Terraform only touches the fields I list. If my Claude Tag channel resource sets just the instructions, everything else stays as it was, right?*

That assumption is wrong for these resources. In Anthropic's Terraform provider, a Claude Tag resource is a declaration of the complete settings of one Slack channel or workspace. Terraform clears any setting that you omit. The single exception is a channel's reply mode, which isn't cleared when left out.

After a setting is cleared, an inherited value takes over. A channel, for example, gets the workspace's value. So a channel resource listing only `instructions` clears a stored `enabled` value. Write out every setting you want to keep. This applies to the Claude Tag API beta for Claude Enterprise organizations.